`SDKElicitationCompleteMessage` is a system message that version 0.2.76 of the Claude Agent SDK for TypeScript added together with MCP elicitation hook types. Elicitation refers to input requests from an MCP (Model Context Protocol) server, and these additions let SDK code handle such requests programmatically. Version 0.2.76 also added `planFilePath`, a field on the input of the `ExitPlanMode` tool, for hooks and SDK consumers.